Claude Opus 4.5, whose API model ID is `claude-opus-4-5-20251101`, became a deprecated model on November 23, 2026, when Anthropic notified the developers using it. Deprecated means that the model still works but is no longer recommended and has a retirement date. On the Claude API, that date is January 22, 2027, and requests to the model fail once it is retired. Anthropic recommends `claude-opus-5-6` or `claude-opus-5-5` as the replacement.